A shop owner who wants a reorder to end up recorded in the books needs several jobs done in sequence: measure how fast each item sells, estimate conservatively when it will run out, decide how much to buy, write the purchase order and the note to the vendor, and leave an entry that the incoming bill can be checked against. Neither the order nor the email should leave until the owner approves it. Anthropic's Small Business plugin, kept in the GitHub repository anthropics/knowledge-work-plugins, assigns this sequence to its `restock` skill.